The manual setup for the Linear × Claude Managed Agents quickstart in anthropics/claude-quickstarts runs as follows:

```bash
ant auth login                  # or export ANTHROPIC_API_KEY
ant apply agents environments
cp .env.example .env
bun run dev
```

The first line handles Anthropic auth, and the second creates the agent and its environment. Between copying `.env.example` and starting the server with `bun run dev`, the developer follows the local dev checklist in `skill.md` for the Linear and webhook halves.